**`--dangerously-load-development-channels` (Claude Code CLI)**

The `--dangerously-load-development-channels` flag enables channels that are not on the approved allowlist, and it is meant for local development. Channels carry the notifications from MCP servers that Claude listens for in a session. Two entry forms are accepted: `plugin:<name>@<marketplace>` and `server:<name>`.

```bash
claude --dangerously-load-development-channels server:webhook
```

Because the flag prompts for confirmation, it takes effect in interactive sessions. Claude Code ignores it when `-p` is present.